When a main agent built with the Python Claude Agent SDK delegates work, a separate conversation begins, fully isolated from the main one. The worker, called a sub-agent, brings its own system prompt, its own list of permitted tools and its own model. It works until it is finished, and the main agent receives nothing but the final answer. The main agent sets all of this in motion by calling the `Task` tool with a `subagent_type` and a `prompt`, as in this console line from the Agent SDK workshop demo:

```
→ calling Task(subagent_type='researcher', prompt='Find Tinplate Merchant Systems recent product announcements and Q4 financials')
```